A developer who keeps typing the same request for an artifact in Claude Code, such as a dashboard of last week's deploy failures by service, can invoke it as a command instead. Artifacts are interactive web pages published from a session to claude.ai, available on Pro, Max, Ultra, Team, and Enterprise plans. The way to make the repeated prompt callable as a command is to turn it into a skill.